**What actually happens to a document inside Unstructured Transform?**

The Unstructured Transform plugin, listed in the Claude marketplace, runs a configurable pipeline with four parts. It partitions the document into structured elements, meaning pieces such as titles, paragraphs and tables. It can then enrich those elements with vision-language passes, which is an optional step. It chunks the content for retrieval. And it generates embeddings for a vector store. So the pipeline goes beyond format conversion: chunking and embedding are part of it, alongside partitioning and the optional enrichment.